**Losing your place in a long thread**

Halfway up a long conversation about a database migration, Samira rereads an earlier answer and sends a follow-up question. The view jumps to the bottom, and she has to hunt for the passage again.

In the Claude Code VS Code extension, `claudeCode.scrollToBottomOnSend` causes that jump. It defaults to `true` and scrolls the conversation to the bottom whenever you send a message. If Samira turns it off, the conversation stays where she left it. The setting needs extension v2.1.275 or later.

A related setting affects reading replies. `claudeCode.pinPrompt`, also `true` by default and available from v2.1.330, keeps your message pinned at the top while you scroll through Claude's reply. Samira leaves it on so her question remains in sight during long answers. Both settings are found by searching VS Code's settings for their full names.